An `AgentDefinition` factory in the Claude Agent SDK is a function that returns a subagent definition, and it can change both `prompt` and `model` according to a condition. This Python security reviewer keeps its tools fixed at `Read`, `Grep` and `Glob`. Strict, high-stakes reviews get the more capable model through the `opus` alias, and other reviews use the `sonnet` alias.

```python
def create_security_agent(security_level: str) -> AgentDefinition:
    is_strict = security_level == "strict"
    return AgentDefinition(
        description="Security code reviewer",
        prompt=f"You are a {'strict' if is_strict else 'balanced'} security reviewer...",
        tools=["Read", "Grep", "Glob"],
        model="opus" if is_strict else "sonnet",
    )
```